Ibrahim is adding chat, screen sharing and custom signaling to a Windows app for remote music lessons. He guessed two include paths correctly, but his guess for the signaling one was wrong.

In the Zoom Video SDK for Windows, helper headers live in a `helpers/` folder. The Windows API reference in the partner-built Zoom plugin for Claude (anthropics/knowledge-work-plugins) shows that most follow the pattern `helpers/zoom_video_sdk_<name>_helper_interface.h`. The names are user, audio, video, share, chat, recording, livestream, livetranscription, phone and video_source.

Two headers in the folder break the pattern because `_helper` is absent from their file names. One covers the command channel, which is the SDK's custom signaling feature, and the other covers sending raw audio. Ibrahim's corrected includes, with the raw audio header added for later work, are:

```cpp
#include "helpers/zoom_video_sdk_chat_helper_interface.h"
#include "helpers/zoom_video_sdk_share_helper_interface.h"
#include "helpers/zoom_video_sdk_cmd_channel_interface.h"
#include "helpers/zoom_video_sdk_audio_send_rawdata_interface.h"
```